# From Keyboard to Pull Request: A Timeline of Slash Command Checks

This timeline places four checks from the testing-strategies reference of the command-development skill (plugin-dev plugin, anthropics/claude-plugins-official) along the path that a Claude Code slash command takes from authoring to CI.

**While authoring.** Inline bash, written with the `` !` `` syntax, is tried out with a sample command, `.claude/commands/test-bash.md`. After `/test-bash` runs, the date and the echo output should both appear, and the debug logs should show no errors.

```markdown
---
description: Test bash execution
allowed-tools: Bash(echo:*), Bash(date:*)
---

Current date: !`date`
Test output: !`echo "Hello from bash"`

Analysis of output above...
```

**Once several commands form a workflow.** The Command Sequence scenario follows a state file through its life. It should be created by `/workflow-init`, read by `/workflow-step2` as that step executes, and cleaned up by `/workflow-complete`.

**At `git commit`.** The script `.git/hooks/pre-commit` lists staged command files with `git diff --cached --name-only | grep "\.claude/commands/.*\.md"`. With no changed commands it exits 0. Otherwise each file goes through the structure validator, and the first failure ends the hook with exit code 1:

```bash
for cmd in $COMMANDS_CHANGED; do
  echo "Checking: $cmd"

  if ! ./scripts/validate-command.sh "$cmd"; then
    echo "ERROR: Command validation failed: $cmd"
    exit 1
  fi
done
```

**On `push` or `pull_request`.** The GitHub Actions workflow `.github/workflows/test-commands.yml` starts on `ubuntu-latest`. It runs `validate-command.sh` (structure) and `validate-frontmatter.sh` (frontmatter fields) on each `.claude/commands/*.md` file, and it fails if `grep -r "TODO" .claude/commands/` finds any TODOs.